**Distributing an MCP server that works on the user's machine**

Reading local files, driving desktop apps and talking to localhost services all require a Model Context Protocol (MCP) server to touch the user's own computer. Sparing those users a Node or Python setup means shipping the local stdio server and its runtime as one archive with the `.mcpb` extension. The format is called MCP Bundles (MCPB), and the agent skill that produces the package is `build-mcpb`, from the `mcp-server-dev` plugin.